**Where the JSON schema goes in a Bedrock tool definition**

Describing a tool's input to Claude on Amazon Bedrock starts with a JSON schema: an object type, a `properties` map in which each field has a type and a description, and a `required` list of field names. This schema is placed under `json`, which sits inside `inputSchema`. Beside `inputSchema` go the tool's `name` and `description`, and all three are wrapped in the outer key `toolSpec`. A Python version shows the nesting:

```python
input_json = {
    "type": "object",
    "properties": {
        "author": {"type": "string", "description": "The author's name"}
    },
    "required": ["author"]
}

schema = {
    "toolSpec": {
        "name": "article_details",
        "description": "Extracts key information from an article",
        "inputSchema": {"json": input_json}
    }
}
```